Marisol runs a small landscaping company and has one free hour each morning for the phone. She has dozens of prospects and no clear idea which to ring first or what to say when they pick up.

Anthropic's Small Business plugin, kept in the GitHub repository anthropics/knowledge-work-plugins, has a skill for this called `call-list`. It builds the owner's call list for the day. First it runs a companion skill, `lead-triage`, to rank the top five leads most worth calling. It then supplies talking points drawn from email history, blocks time on the calendar once the owner confirms, and drafts follow-up messages for approval. Marisol ends up with a ranked list and the context she needs to start dialing.